**CEL `condition` for pinning the AWS account**

A CEL `condition` in a Claude API Workload Identity Federation (WIF) rule can pin the AWS account ID. To do so, it matches the `aws_account` field found inside the token's `https://sts.amazonaws.com/` claim. This works as a second check alongside `subject_prefix`, the field that matches the token's subject, and it guards against that prefix being misconfigured.